**Can I check tunneled OAuth sign-in from any laptop in Claude Enterprise?**

*I assumed the MCP tunnel carries the whole OAuth flow, login page included. Our identity provider is on the corporate network only, so can I verify from my home machine?*

Only if that machine can reach the authorization endpoint, the sign-in URL of your OAuth authorization server. A sign-in has two callers. Claude calls the metadata, the token endpoint and any dynamic client registration endpoint, and each can be public or on a tunnel hostname. The member's browser calls the authorization endpoint itself, so that URL must be public or on a corporate network that the device is on. Browsers can't load tunnel hostnames, which accept connections only from Claude. In your case, run the check from a device on the corporate network.